# Pairing session: "Where do I put the GitHub credential?" (Claude Managed Agents, Java SDK)

Two developers are wiring a GitHub MCP (Model Context Protocol) server into a Claude Managed Agent, using the beta API of the Anthropic Java SDK.

**Ines:** I started the agent with `client.beta().agents().create(AgentCreateParams.builder().name("GitHub Assistant").model(BetaManagedAgentsModel.of("claude-opus-5-6"))`. What goes after the model?

**Tomás:** One `addMcpServer` and two `addTool` calls. One `addTool` takes the agent toolset, `BetaManagedAgentsAgentToolset20260401Params`, and the other takes the MCP toolset. You need two MCP imports, and they share a package:

```java
import com.anthropic.models.beta.agents.BetaManagedAgentsMcpToolsetParams;
import com.anthropic.models.beta.agents.BetaManagedAgentsUrlMcpServerParams;
```

**Ines:** On `BetaManagedAgentsUrlMcpServerParams` I set `name` to `"github"` and `url` to `"https://api.githubcopilot.com/mcp/"`. On `BetaManagedAgentsMcpToolsetParams` I set `mcpServerName` to `"github"`. The credential still has no home.

**Tomás:** It stays off the agent. The connection is divided between two objects. The agent says which server exists and at what URL, without any auth. A vault, which is a store of credentials, holds the credential for that URL, and the session attaches the vault.

**Ines:** So the vault ID shows up when I start the session?

**Tomás:** Yes, in `addVaultId`:

```java
var session = client.beta().sessions().create(SessionCreateParams.builder()
    .agent(BetaManagedAgentsAgentParams.builder()
        .id(agent.id())
        .version(agent.version())
        .build())
    .environmentId(environment.id())
    .asyncTools(BetaManagedAgentsSessionAsyncToolsEnabledParams.builder().build())
    .addVaultId(vault.id())
    .build());
```

**Ines:** And `agent` there is the object I created earlier, passed by ID and version.

**Tomás:** Right. The agent is persistent, so create it once in setup, store the ID, and keep `agents().create` out of the request path. The session then gets its MCP credentials from the vault or vaults attached to it.